**I want to resume a Claude conversation tomorrow, but the agent may exit with slow async tool calls unfinished. What state should `messages` be left in?**

Every call answered with `status: "running"` should get a final result. Anthropic's Python loop for async tools on the Messages API does this in `finally`:

```python
finally:
    unsent = take_finished(0)  # own helper: results of calls already finished
    for tool_use_id in running:
        content = f"{packages[tool_use_id]}: This tool call was stopped before it finished. Its outcome is unknown."
        unsent.append({"type": "tool_result", "tool_use_id": tool_use_id, "content": content, "status": "failed"})
    stop.set()  # a threading.Event that the work checks
    executor.shutdown(wait=False, cancel_futures=True)
    if unsent:
        add_results(unsent)  # own helper: writes to messages
```

`running` and `packages` track unfinished calls by id. This block sends no request. The results count when the conversation is sent again, so save `messages` there, even if the loop failed.